**Availability of the Microsoft 365 connector for Claude**

The Microsoft 365 connector for Claude was available to all Claude Team and Enterprise plan customers as of October 16, 2025, the day Anthropic announced it. Setup happens in a fixed order. Administrators must first enable the connector for their organization, and only then can individual users authenticate with their accounts. The connector links Claude with SharePoint, OneDrive, Outlook and Teams.